**Q: Hi all, new to the Compliance API. Some of our `claude_user_seat_tier_updated` records have null in one of the tier fields. Is that missing data I should discard?**

Keep them, because the nulls have meaning. In the feed at `GET /v1/compliance/activities`, this activity reports a change to an organization member's seat tier. `previous_seat_tier` is the tier before the change and `current_seat_tier` is the tier after it. Both are optional strings that can be null:

- A null `previous_seat_tier` means the member had no seat assigned before this change.
- A null `current_seat_tier` means the member's seat was removed.

Dropping those records would lose the events where a seatless member received a seat and the events where a seat was taken away.